**`temperature`, `top_p` and `top_k` in API version `2026-10-21`**

`temperature`, `top_p` and `top_k` are Claude API request parameters with the status "removed" in API version `2026-10-21`. A request on that version that includes any one of them returns a 400 error. Removal by an API version applies to every model, so choosing a different Claude model does not avoid the error. Anthropic recommends leaving the three parameters out.